A smart-home assistant uses the Claude Java SDK's tool runner, the helper that runs the tools Claude calls, to check thermostats and lights. Users complain that nothing appears until a reply is finished. The developer assumes that showing live text means dropping the helper and writing the tool loop by hand.

That rewrite is unnecessary, because the tool runner streams too. Calling `toolRunner.streaming()` yields one `StreamResponse` per turn, and the runner still runs the tools. A `StreamResponse` is the SDK object that delivers a response as a sequence of events, so the assistant reads each turn's events and shows them as they arrive.

One caution applies in this mode. The runner skips a tool call that `max_tokens` cut off, but it runs a call with invalid JSON input, so the thermostat and lighting tools should check their input themselves.